`/simplify` is a bundled skill that ships with the Claude Code CLI. You append it to a prompt so that it runs after the changes are made. It then launches parallel agents that review the changed code for reuse, quality, efficiency and compliance with `CLAUDE.md`, the project's shared instruction file. All four checks happen in one pass.

```
> hey claude make this code change then run /simplify
```